To find out whether a message from a Claude Code mod reached another session, subagent or teammate, read the `isDelivered` field on the value that `$.session.send` resolves with. `true` means the message was queued; `false` comes with a `reason` explaining why nothing was delivered. In a `/ping` command's `command.run` hook, where `e.args` is the session id the user typed, a failure can be shown as a toast:

```javascript
const sent = await $.session.send({ to: { sessionId: e.args }, text: 'Status? One line.' })
if (!sent.isDelivered) $.ui.toast('Not delivered: ' + sent.reason)
return {}
```

On success, your own session displays nothing and the other session's Claude reads the text.